**Q: Am I right that the LinkedIn part of Windsor.ai for Local Business is about organic company pages, and that it can split followers by industry?**

Correct on both points. The `linkedin-pages` skill in the Windsor.ai for Local Business plugin for Claude covers organic LinkedIn company pages through Windsor.ai. At the page level it reports follower growth and page views. For posts it reports impressions, clicks, reactions, comments, shares and engagement rate. It also offers breakdowns by industry, and these apply to visitors as well as followers, so you can look at the industries behind both groups.